**`isSupportMultipleVideos()` and `getMaxRenderableVideos()`**

`isSupportMultipleVideos()` and `getMaxRenderableVideos()` are methods on the media stream of the Zoom Video SDK for Web. The first checks whether gallery view is possible. The second returns the maximum number of videos that can be rendered. Both are documented in the Video SDK Web reference of the partner-built Zoom plugin in anthropics/knowledge-work-plugins, and both need the stream, which `client.getMediaStream()` provides only after joining.

```javascript
const multipleVideosSupported = stream.isSupportMultipleVideos();
const maxRenderable = stream.getMaxRenderableVideos();
console.log('Can render up to', maxRenderable, 'videos');
```